**Troubleshooting: volunteer program documents created with Claude**

These entries apply to the document set from Claude Academy's volunteer management example: role descriptions, an onboarding guide, communication templates and an Excel tracker.

**Symptom: one document was edited and the others now disagree with it.**
The materials reference each other. The onboarding guide mentions roles from the role descriptions, the templates use handbook language, and the tracker aligns with the defined roles. Whenever one document changes, review the related ones. For a policy change, tell Claude what to revise, for example: "update the training timeline in the onboarding guide to reflect the new 6-week schedule".

**Question: what does the onboarding guide contain, and where is the handbook?**
The example guide runs from initial inquiry to first assignment. Its parts are welcome materials, a 4-week timeline broken into phases, background check procedures, training modules and the handbook itself, which is 15 pages on policies, procedures, safety protocols and program information.

**Question: which messages might need checking after a change?**
The example library holds 12 ready-to-use email and message templates: welcome sequences, training reminders, monthly newsletters, check-in requests, appreciation messages, event invitations and emergency communications. Each has customization guidance and a suggested sending schedule.

**Symptom: a new staff member does not know which document to open.**
The set is written in enough detail for staff new to volunteer management to implement it, with step-by-step processes, customization instructions and clearly labeled spreadsheets. For orientation, Claude Academy suggests a simple "How to Use This System" overview that tells staff which materials to use when.